**Q: One-line version of the QuickBooks traps file in Anthropic's Small Business plugin?**

Trust the rows over the shortcut. The file, `quickbooks-report-traps.md`, states its theme this way: a QuickBooks tool's convenience answer "is not trustworthy when the rows say otherwise." By convenience answer it means things like a `summary` object or a readiness flag.

Two instructions for the plugin's skills follow from that: "Total the rows yourself, and believe the call that returned rows." The profit-and-loss report is one case. Its summary can show `totalExpenses: 0` while its own rows carry a real `Expenses` total, and a skill is meant to go with the rows.